**A schema failure can slip into an automatic replay**

A response that stopped with `schema_enforcement_failed`, which can happen on models later than Claude 5.5, should be excluded when a conversation is resent to a new message thread (Claude API beta). Automatic recovery doesn't guarantee that. It sends one create request after `thread_not_found` and drops the `cache_control` breakpoints of previous turns, yet the failed response can travel with it. The component doing this recovery is the SDK thread helper, so remove that response yourself when you use it.